**Counting active Claude Design users**

An organization that has Claude Design enabled can check how many people use it each day, week and month, and can chart daily and weekly trends across periods of 1 week, 1 month, 3 months or 1 year. The figures use UTC and update once a day. An Enterprise plan with the Analytics API enabled can retrieve Claude Design analytics through that API too. In the Team and Enterprise dashboard, the page is Analytics > Claude Design.